A DevOps engineer at a sports analytics startup created his workspace in a US region of AWS and told teammates that the model now does its computing in America. A coworker asks which setting shows that.

The region doesn't show it. The startup uses Claude Desktop on third-party (3P), the deployment mode that routes inference through a configured provider, with Claude Platform on AWS. There, the workspace's AWS region sets the address that Claude Desktop calls, not where inference runs.

The relevant setting is the workspace's default inference geography. To keep inference in the United States on Claude 4.6 and later models, he makes two changes:

1. Set the workspace's default inference geography to `us`.
2. Allow only `us`.

Even with these settings, conversations on Claude Platform on AWS are sent to Anthropic and governed by Anthropic's Commercial Terms of Service.